# How to create an MCP tunnel in the Claude Console

MCP tunnels on Claude Platform (research preview) route agent traffic to MCP servers in your private network. Creating one requires the admin role in your organization. Someone with the developer role can open the **MCP tunnels** page and read tunnel details, but cannot make changes.

1. **Pick the workspace first.** Use the workspace picker in the Console sidebar. Tunnels are scoped to a workspace, and the new one goes into whichever workspace is selected at the time.
2. **Open the MCP tunnels page** at `platform.claude.com/workspaces/default/resources/mcp-tunnels` and click **New tunnel**.
3. **Enter a name** in the **Create tunnel** dialog. The field is required. The name labels the tunnel in the list, on its detail page, and in the MCP server picker used when configuring an agent. You do not choose a domain, because one shaped like `abcd1234.tunnel.anthropic.com` is assigned for you.
4. **Decide on programmatic access.** This option lets the tunnel stack, the software you run inside your network, obtain its credentials automatically through Workload Identity Federation. The **Set up programmatic access** toggle starts switched off, and it is shown only to roles that can manage federation rules. Other roles see a notice there, and their stack follows the manual flow. The remaining steps are identical in both cases.
5. **Click Create tunnel.** The Console provisions the tunnel and takes you to its detail page.
6. **Copy two values from the detail page.** You need the tunnel ID, which starts with `tnl_`, and the tunnel domain, with or without programmatic access. The domain becomes the `tunnel_domain` setting of the stack's proxy, and it also goes in the SAN (subject alternative name) of the server certificate.